**Briefing for privacy program managers: triaging a roadmap**

Anthropic's claude-for-legal repository contains the privacy-legal plugin, whose use-case-triage skill can sort many processing activities at once. A feature list, a roadmap or a backlog sets off batch triage.

**Format.** Claude is instructed to put a summary table first and then expand every entry that is not PROCEED. The template looks like this, where PIA is a privacy impact assessment, DPIA a data protection impact assessment and DPA a data processing agreement:

| # | Activity | Classification | Key condition / blocker |
|---|---|---|---|
| 1 | [activity] | 🟢 Proceed | — |
| 2 | [activity] | 🟡 PIA required | Lawful-basis assessment needed; vendor DPA not in place |
| 3 | [activity] | 🟠 DPIA mandatory | Large-scale special category data |
| 4 | [activity] | 🔴 Stop | Privacy policy conflict — purpose limitation |

**Policy conflicts.** Among the common ones the skill watches for are retaining data beyond the limits stated in the privacy policy, and collecting a category that the policy never lists. The second needs a policy update before launch, or the collection has to end.

**Conditions.** A PIA REQUIRED or DPIA MANDATORY result comes with a table of conditions to meet before proceeding, laid out by requirement, owner and a done checkbox. The example rows cover a full-format DPIA, a legitimate interest assessment (if that is the basis), consultation with the data protection officer (DPO), a vendor DPA, a privacy policy update before launch, a built and tested consent mechanism, and a data subject rights process that covers the new data category.

**AI decisions.** Where an AI system makes or influences decisions about individuals, Claude is to say that an AI impact assessment is likely required in addition to the PIA. It points to `/ai-governance-legal:aia-generation [activity]` to run in parallel, since neither assessment substitutes for the other.